`POST /v1/organizations/invites`, the Admin API's create-invite endpoint, accepts no seat or tier parameter for Claude Enterprise organizations. On plans with a finite pool of purchased seats, the seat is chosen automatically from the lowest tier that has availability. When no seat is free, the endpoint does not buy another one. The request fails with a 400 error instead.